**`external_key` in `org_workspace_policy_updated`**

The `external_key` field belongs to the `org_workspace_policy_updated` activity in Anthropic's Compliance API (`GET /v1/compliance/activities`). It states whether, after the Workspace Policy update, a Workspace that retains inference data must have a customer-managed key, and which keys it may use. Its `type` takes one of three values:

- `optional`: a customer-managed key is not needed.
- `required_any`: a key is required, and any key is allowed.
- `required_specific`: the Workspace must use a listed key, or one bound to its user profile.

The field is included only when the organization is enabled for it.